**Editing `sandbox.filesystem` during a session**

The `sandbox.filesystem` lists in Claude Code, including `allowWrite`, `denyWrite`, `denyRead`, and `allowRead`, set which paths sandboxed commands can read and write. They can be edited while a session is under way, and Claude Code applies the change to that running session. Adding `~/.pgpass` to `denyRead` partway through, for example, is picked up by the session already in progress.